"Happy to differentiate. Do you have a specific lesson in mind? You can paste it, share a file, or tell me the grade + topic + standard and I'll work from that." Claude is told to ask this before proceeding when a teacher requests math differentiation with no lesson in view. If a lesson already came up earlier in the chat, Claude instead works from it and does not request it again. Anthropic's `k12-lesson-differentiation` math reference labels these cases Scenario C and Scenario A, alongside Scenario B for an upload and Scenario B2 for a URL link.